**Does the judge in /math-proof:siege get the same instructions every round?**

No. In the `siege` skill of the math-proof Claude Code plugin, the judge is the sub-agent that plans each round, and its plan brief contains placeholders filled according to the round number r. `{CONCLUDE_RULE}`, which says when the judge may conclude, has one wording while r is below the MIN_ROUNDS setting and another from round MIN_ROUNDS on. `{HORIZON}`, a warning that the run is ending, is empty until the last two rounds, MAX_ROUNDS−1 and MAX_ROUNDS. `{ESC_SUMMARY}`, which adds rules for the judge's running summary, is empty before round ESC_ROUND and is filled in from that round onward.